Maren runs a small catering business, and a script files her event notes in Notion. Last week it created a wedding menu page under the wrong client's page, and she wants the script to move it.

The Notion API reference in the notion-api skill of Anthropic's claude-tag-plugins repository explains the obstacle. It states that everything in Notion has a `parent`, the object that contains it. The parent is set once, at creation, and cannot be changed via the API. The update call for a page, `PATCH /pages/{id}`, accepts only `properties`, `archived`, `icon` and `cover`.

Maren's script therefore has to pick the correct container before it calls `POST /pages`. For a menu that belongs under a client's page, the request body carries that page's ID:

```json
{"type": "page_id", "page_id": "..."}
```